Rapidly changing sources expose a trade-off in Claude Platform's web fetch tool. Results are cached for better performance and fewer redundant requests, which means the text Claude reads can lag behind the live page. The caching is handled automatically, and it may be adjusted over time for different content types and usage patterns. When a user explicitly asks for fresh content, or the page changes quickly, accept the higher latency and skip the cache. On `web_fetch_20260309` and later versions, including `web_fetch_20260318`, the setting is `"use_cache": false`; the default is `true`.